**Q: Want a clickable trace link in our logs for every Claude Managed Agents session. How's the URL assembled in Java?**

It has two variable parts: a workspace segment and the session ID. `client.beta().sessions().create(...)` returns the session, and `session.id()` gives the ID that ends the address, in the pattern `https://platform.claude.com/workspaces/default/agents/sessions/<session ID>`.

```java
String workspace = "default"; // or your workspace ID
System.out.println("Trace: https://platform.claude.com/workspaces/"
    + workspace + "/agents/sessions/" + session.id());
```

The word `default` is correct only when the API key is in the Default workspace. For a key in any other workspace, replace `default` with that workspace's ID. Keeping the segment in a variable, as above, lets one log statement serve both cases.